**Organization policy for Claude Code: which feature?**

*Q: I administer Claude Code for our company. What's the feature called for pushing out org policy centrally? I keep landing on cloud environment options, which don't look like it.*

The name to look for is server-managed settings. In Claude Code, server-managed settings are organization policy, and they are delivered from the admin console.

The neighboring features do other jobs. A cloud environment configures what a cloud session runs in, namely its network access, environment variables, network secrets and setup script. SessionStart hooks are setup committed to a repository that runs in local and cloud sessions. When the goal is policy that comes from the organization through the admin console, server-managed settings are the right fit.